Turning a rough draft into a polished, finished document without stepping outside Word is a job for Claude for Word. A person who has an early version of a document and wants to bring it to a finished state can do that work with Claude right in the document. Claude Academy demonstrates this use of Claude for Word in a 7-minute video tutorial.